**Three changes a timestamp-based job overlooks**

Consider one night in a Claude Enterprise organization: a scan verdict arrives late for one plugin, a second plugin gains a stored version that is waiting to be served, and a third is removed by a Git synchronization or an account deletion. A Plugins API job must catch each differently. It rereads `content_scan` for the first, checks `latest_version_id` against last run's value for the second, and notices the third missing from the full listing, as no event is sent. A job that skips plugins by `updated_at` can miss all three.